**Q: When does the MCP Inspector V2 group meet, and where can I catch up if I miss a call?**

The Model Context Protocol (MCP) Inspector V2 Working Group holds a 60-minute Working Session every Wednesday at 11:00 America/New_York, for technical discussion and proposal review. Meetings are held at meet.modelcontextprotocol.io/tag/inspector-v2-wg, and agendas are posted at least 7 days in advance under current MCP meeting policy. After a missed session, look in the "Meeting Notes — Inspector V2 WG" discussion category on GitHub. That category is in the `modelcontextprotocol/modelcontextprotocol` repository, not in `modelcontextprotocol/inspector`, where the Inspector itself is developed.